**We use Claude Code through a third-party provider, and I mostly live in the Desktop app. Neither `/ship` nor `/steward` works there. What now?**

Use the Claude Code CLI for those two commands. When the Desktop app runs with a third-party provider, both `/ship` (which opens a pull request and keeps working on it) and `/steward` (which starts that follow-up work on an already open pull request) can be off. Start `claude` in a terminal and type the command there. One version condition applies on a third-party provider: `/ship` requires Claude Code v2.1.331 or later.